Seeing the general `claude --help` text when you asked for the runner's help means the installed Claude Code predates 2.1.224 and can't yet run sessions for a self-hosted environment, the Team and Enterprise public beta that executes cloud sessions on your own hosts. The fix is an update, or, where `claude` comes from a container image, a rebuild using 2.1.224 or newer. Runner-specific usage text that lists flags like `--environment-secret-file` signals readiness. The command that produces one result or the other is:

```bash
claude self-hosted-runner --help
```